**What happens in the Python SDK's thread helper if the Claude API simply can't store my conversation?**

It depends on how you created the helper. With message threads (beta, Messages API), a continue request that fails with `thread_not_found` triggers a replay, meaning the full conversation is sent to start a new thread. If the continue request right after that replay gets `thread_not_found` again, the conversation is one the API can't store.

A helper created with `unsupported_request_behavior="continue_unthreaded"` then sends that turn and all later ones without `thread`. A helper without the setting replays the conversation in full on every turn. Python needs `anthropic` 2.2.0 or later. The helpers in other SDK languages act the same, and TypeScript spells the option `unsupportedRequestBehavior: "continue_unthreaded"`.